# Design note: the Gradle build of a Kotlin MCP client

A Kotlin client for the Model Context Protocol (MCP) sits between two parties, Claude and an MCP server that supplies tools, and its build script pulls in a library for each. The project starts as a Kotlin **Application**, generated by `gradle init` inside a `kotlin-mcp-client` directory or by the IntelliJ IDEA project wizard. The generated `build.gradle.kts` is then replaced with this one:

```kotlin
val mcpVersion = "0.16.0"
val ktorVersion = "3.2.3"
val anthropicVersion = "2.15.0"
val slf4jVersion = "2.0.17"

plugins {
    kotlin("jvm") version "2.3.20"
    id("com.gradleup.shadow") version "8.3.9"
    application
}

version = "0.1.0"

repositories {
    mavenCentral()
}

application {
    mainClass.set("MainKt")
}

dependencies {
    implementation("io.modelcontextprotocol:kotlin-sdk:$mcpVersion")
    implementation("io.ktor:ktor-client-cio:$ktorVersion")
    implementation("com.anthropic:anthropic-java:$anthropicVersion")
    implementation("org.slf4j:slf4j-simple:$slf4jVersion")
}
```

Three plugins are applied, the main class is `MainKt`, and all four dependencies resolve from Maven Central. The latest versions can be checked on the releases page of the `modelcontextprotocol/kotlin-sdk` repository on GitHub. The command `./gradlew build` tests the configuration.

Two of the libraries correspond to the two client objects held by the `MCPClient(apiKey: String)` class. Although the application is written in Kotlin, it reaches Claude through the Anthropic Java SDK, `com.anthropic:anthropic-java`. The MCP side comes from the MCP Kotlin SDK, whose `Client` receives a name and version through `clientInfo`:

```kotlin
private val anthropic = AnthropicOkHttpClient.builder()
    .apiKey(apiKey)
    .build()

private val mcp: Client = Client(
    clientInfo = Implementation(name = "mcp-client-cli", version = "1.0.0")
)
```

Note that the Gradle project version, `0.1.0`, is a separate value from the `1.0.0` passed to `Implementation`.